**My main Claude agent pauses for ten-ish minutes while a side-task runs, then comes back to a cold cache. Is the pricier TTL meant for this?**

Yes. Writing a Claude prompt cache entry with the 1-hour TTL (time to live) costs 2× base input price, and that pays off in just one window: requests sharing a prefix that start 5 to 60 minutes apart. A side-task running past 5 minutes between cache reads fits, as does a very long generation or a user who replies after 20 minutes.

```json
"cache_control": {"type": "ephemeral", "ttl": "1h"}
```

Check your model first. On Claude Fable 5.2, Claude Fable 5.1, Claude Mythos 5.2 and Claude Mythos 5.1, keep-alive requests that refresh a 5-minute entry usually cost less.